Before Claude drafts a brief, reviews a contract or assists with research, a legal team should be able to answer a few questions. Who is the lawyer supervising this work? How will the results be checked against primary sources? What record will show how AI was used? Anthropic recommends settling these in advance, describing them as keeping a lawyer in the loop, verifying output and documenting AI use. What a given practice actually needs depends on its jurisdiction, clients and matters.